**One computer use agent, two machines: a MacBook and a virtual display**

A developer builds an agent with Claude's computer use tool on a macOS laptop and then deploys it to a virtual display. The screenshot handling differs between the two.

| | MacBook with Retina display | Virtual display |
| --- | --- | --- |
| Logical size | 1440x900 | Chosen by the developer |
| Raw capture | 2880x1800 | Same as the display size |
| Correction | Account for a device pixel ratio of 2 | None if the image fits the model's limits |

Retina captures have twice the resolution of logical coordinates. The fix is either to downscale the screenshot by 2x before sending it or to halve Claude's coordinates before clicking.

To fit the limits for models earlier than Claude Opus 4.7 (1,568 pixels on the long edge, 1.15 megapixels), this Python code works from the logical size. `capture_and_resize` and `perform_click` are the application's own functions.

```python
import math


def get_scale_factor(width, height):
    long_edge_scale = 1568 / max(width, height)
    total_pixels_scale = math.sqrt(1_150_000 / (width * height))
    return min(1.0, long_edge_scale, total_pixels_scale)


scale = get_scale_factor(1440, 900)  # about 0.942
screenshot = capture_and_resize(int(1440 * scale), int(900 * scale))  # 1356x847


def execute_click(x, y):
    perform_click(x / scale, y / scale)
```

On the virtual display, the developer picks 1280x800 because the agent drives a web application; 1366x768 is the other suggested web size, and general desktop work suits 1024x768 or 1280x720. For 1280x800 the helper returns `1.0`, since it never upscales. Resolutions above 1920x1080 are best avoided for performance reasons, and higher resolutions demand accurate coordinate scaling. Both machines return base64 PNG or JPEG with metadata such as a timestamp or display state, and large images can be compressed.